A property-management bot pulls tenant maintenance messages through the company's own lookup function, then reads appliance care pages online. The developer worries that a link planted in a tenant's message could be used to carry other data out.

The page reading comes from Claude Platform's web fetch tool, and four measures apply when data exfiltration is a concern:

- Disable the web fetch tool entirely.
- Use `max_uses` to limit the number of fetches in a turn.
- Use `allowed_domains` to restrict fetches to known safe domains, such as the appliance makers' sites.
- Use `url_sources` to stop client-side tool results from counting as a source of URLs, which covers links arriving through the lookup function.

The cap has two caveats. With Resumable Messages, which are in beta, a turn resumed with a resumption token can exceed `max_uses`. In Managed Agents, web fetch comes without `max_uses`.